Client `tool_result` blocks are how your code returns output from tools it runs, and a Claude API turn made up only of server tool calls needs none of them. Server tools are executed by Anthropic, so their result blocks are normally in the response already. The turn can still come back suspended, for example with the stop reason `pause_turn`, and then you re-send it as-is.